**Q: How does plugin-dev's size-limit hook actually reject oversized content?**

It prints a small JSON decision to stderr and exits with code 2. In the configuration-driven Claude Code hook example from the plugin-dev hook-development reference, `file_size` holds the length of the tool input's content and `max_file_size` holds the limit read from the configuration file. The script reaches this test only in strict mode:

```bash
if [ "$file_size" -gt "$max_file_size" ]; then
  echo '{"decision": "deny", "reason": "File exceeds configured size limit"}' >&2
  exit 2
fi
```

The JSON has two fields: `decision`, set to `"deny"`, and `reason`, set to `"File exceeds configured size limit"`. The `>&2` redirect sends that line to stderr, and `exit 2` follows it.